`retry-after` and `x-should-retry` are two response headers that steer retries in the Anthropic Ruby SDK. The first governs timing: between attempts the SDK waits as long as `retry-after` says, or it uses a short exponential backoff. The second governs the decision itself. When a Claude API response carries `x-should-retry` set to `true` or `false`, the SDK follows that value instead of the status code.